Is this finding in scope, how should it be reported, and what should the report contain? Someone preparing to tell Anthropic about a jailbreak, prompt injection, or harmful output from Claude finds these topics covered in one place, the program policy of the Model Safety Disclosure Program on HackerOne. Reviewing it is the step Anthropic requests ahead of any submission.